**Prompt caching in Managed Agents sessions**

Prompt caching is built into Claude Managed Agents sessions. It caches historical tokens that repeat over the course of a session, where a session is a stateful interaction with an agent. The effect is twofold: processing time goes down and cost goes down. It belongs to the set of built-in session features, which also includes context compaction and extended thinking.